**Briefing: using Vanta from Claude with the Vanta plugin**

*What users can do.* With the Vanta plugin installed in Claude, a user can put questions to Claude about compliance status, learn which tests need attention, and draft fixes to infrastructure, staying in the place where they work throughout.

*Who holds the record.* According to the plugin's listing in the Claude marketplace, Vanta continues as the source of truth. Claude's part, in the listing's account, is to orchestrate security and compliance workflows.

*What ships with it.* Two specialized skills come with the plugin to start. One is called List Tests and the other is called Fix Test.

*How people interact with it.* After installation, users ask questions in plain language. The listing offers four example prompts:

- "What's my SOC 2 completion status?"
- "Show all my most important failing tests"
- "Draft a PR to fix my infrastructure misconfigurations within this repo"
- "Summarize our gaps ahead of the audit"

Between them, these examples cover a status question, a request to see failing tests, a request for a pull request (PR) with infrastructure fixes, and a summary of gaps before an audit.

*Where to learn more.* The listing directs users to the Vanta Help Center.